A finance partner at a software startup reviews pay figures before offers go out, and she wants them laid out the same way each time, with a yearly total she can check. The `/draft-offer` skill in Anthropic's HR plugin (`knowledge-work-plugins` repository) puts them in a Compensation Package table in its output template:

```markdown
| Component | Details |
|---|---|
| **Base Salary** | $[X]/year |
| **Equity** | [X shares/units], [vesting schedule] |
| **Signing Bonus** | $[X] (if applicable) |
| **Target Bonus** | [X]% of base (if applicable) |
| **Total First-Year Comp** | $[X] |
```

Base salary is stated per year. Equity gives shares or units along with the vesting schedule. Both bonus rows apply only where the offer includes them, and the target bonus is a percentage of base. The final row gives total first-year compensation, which matters because, as the skill notes, candidates compare total compensation.